**How do I delete one `claude_gen_file_...` file?**

*Q: Need to remove a single generated file through the Claude Compliance API. Its ID starts with `claude_gen_file_`. Which call?*

There isn't one for that file alone. A generated file whose ID has the `claude_gen_file_...` form cannot be deleted on its own through the Compliance API.

Sending the ID to the file endpoints (`/v1/compliance/apps/chats/files/*`) won't get around this, because they reject that form with a 400 `invalid_request_error` starting `Invalid claude_file_id format`. You can still read the file: the generated-file endpoints (`/v1/compliance/apps/chats/generated-files/*`) accept every ID in a chat message's `generated_files` array for content or metadata.